Normalizing a point from the Claude API to the range 0 to 1 means dividing by the size of the image Claude processed, which is smaller than the upload whenever resizing occurred. The uploaded dimensions are still the input: your helper `resized_size` converts them, with the model's tier limits, into the pre-padding resized size. Use 1568 and 1568 for the standard resolution tier, or 2576 and 4784 for the high-resolution tier. The Python function that wraps both steps is `to_relative_coordinates`.

```python
def to_relative_coordinates(x, y, original_width, original_height,
                            max_edge=1568, max_tokens=1568):
    resized_w, resized_h = resized_size(
        original_width, original_height, max_edge, max_tokens
    )
    return (x / resized_w, y / resized_h)
```